Design effectiveness, as the `audit-support` skill in Anthropic's finance plugin defines it for SOX 404 testing, asks whether a control is properly designed to prevent or detect a material misstatement in the relevant assertion. It is evaluated through walkthroughs, which trace a transaction end-to-end through the process. The evaluation confirms that the control is placed at the right point in the process and that it addresses the identified risk. It is performed at least annually, or when processes change.